Hoping to finish before a Friday meeting, a billing supervisor plans to point the quickest small model at his contract folder. The README of the contracts skill in Anthropic's Claude for Healthcare plugin does not recommend haiku for extraction. In its measurements haiku scored 72% on paraphrase recall (catching facts in disguised wording) and 88% on amendment-chain resolution, and 26% of documents needed rescue by reader agents. Quote rejections triggered retries, and its recall misses are invisible to the rescue pass. The speed he wanted also failed to appear. Haiku, the "fast" model, had the slowest 500-document sweep, 590 seconds on the one test machine against 389 for opus, because weak extraction costs retry rounds and rescue work. The README advises defaulting to the strongest model available.